A prompt cache that already reads well needs no fix, and tool schemas under roughly 10K tokens don't justify tool search, where the search step is overhead. A Claude API project can be in that position across the board, leaving no lever above the ranking floor. Inventing one would be the wrong response. The `/claude-api cost-optimize` pass has still succeeded, and its finding is "no changes recommended".